Files uploaded to claude.ai before Microsoft Purview label reporting was on have no recorded label result, even if they were marked Confidential. The same gap can arise from some ways of adding a file, or because the Claude Enterprise organization isn't one that gets this beta feature. A report built on Anthropic's Compliance API should show those files as unknown and not as unlabeled. In a response, the gap looks like a `purview_sensitivity_labels` field that is either missing or set to `null`.